**Q: Am I right that the Interactive Brokers integration for Claude covers market prices too, and not only what's sitting in my own account?**

Yes, it covers both. On the account side, the Interactive Brokers (IBKR) listing in the Claude marketplace says you can ask about your positions, balances, P&L (profit and loss), allocations and open orders. On the market side, it says you can request real-time quotes as well as historical market data. Once your IBKR account is connected, you could ask Claude in plain language which orders you still have open, then request a current quote or past prices in the same way.